**Q: `json.loads` in my Python script blows up on Claude Sonnet 5.5's reply because there's a paragraph of calculations ahead of the object. Is the model getting the task wrong?**

Probably not. When JSON is requested only through the prompt, without structured outputs, Claude Sonnet 5.5 often works a multi-step problem out in the response text and places the JSON at the end. That closing JSON usually has the right answer. What fails is a parser that expects the entire response to be JSON, which is how your script treats it.

If structured outputs are available to you, switch to them, since the text is then JSON matching your schema. Otherwise, parse the last JSON value in the response instead of the whole string.